**Claude Code Action and multiple repositories**

Claude Code Action (`anthropics/claude-code-action`) cannot work across multiple repositories. Claude's GitHub app token is sandboxed to the current repository only, which means it cannot push to any other repository. Reading is a partial exception: Claude can read public repositories, but that access exists only after it has been configured with tools for doing so.